A general counsel is handed a memo on data leaving the country and asks two questions: where does each statement come from, and is it still good law?

The dpa-review skill, in the privacy-legal plugin of Anthropic's claude-for-legal repository, addresses both when a Data Processing Agreement involves international transfers. It tells Claude to cite primary sources, which it lists as regulation, Commission decision, regulator guidance and controlling case law. The citations are to be pinpoint cites, pointing to the exact passage. Claude is also told to verify that the sources are current and to flag uncertainty for attorney verification.

The skill gives its reason: adequacy decisions, versions of the Standard Contractual Clauses (SCCs) and required supplementary measures change through new Commission decisions, court rulings and regulator guidance.